A warehouse assistant lets staff reorder stock by chat, and it appends every Claude reply to the running conversation before executing whatever tools the reply requests. One afternoon a reply arrives with `stop_reason: "schema_enforcement_failed"` and still contains a reorder call. The developer wonders whether to salvage it.

That stop reason comes from structured outputs on the Claude API, the feature covering JSON schema output and strict tool use (`strict: true` on tools). Models later than Claude 5.5 can return it when a response doesn't match its schema. Recovery begins by throwing the whole response away. The assistant must not execute any tool calls found in it, including earlier calls that stayed in the response, and must not add it to the conversation history. In practice the developer moves the `stop_reason` check ahead of both the append and the tool execution, running tools only at `tool_use`.